Members who turn on Cowork's features inside claude.ai chat stop adding their chat and Cowork usage to the `chat` and `cowork` rows of the legacy Claude Enterprise usage report. The feature is called Chat and Cowork unified, and that usage moves to its own product value. In the Claude API's `GET /v1/organizations/analytics/usage_report`, called with a `read:analytics` key, the `product` field shows it as `chat_cowork_unified`. Filtering on that value works only where the unified experience is available.